Arjun, an IT administrator, gets a ticket: on one developer's Mac, Claude can work with the iOS Simulator pane in the Claude Code desktop app, and on another it can't. He wants to know what decides this and how to make it uniformly off.

The managed key `disableMobileSimulatorTools` explains the pattern. While it is unset, which is the default, or set to `false`, Claude's simulator tools follow each person's own settings toggle in the desktop app, unless another organization setting turns them off. Two developers with different toggles therefore get different behavior.

To block the tools for everyone, Arjun writes this in `managed-settings.json`:

```json
{
  "disableMobileSimulatorTools": true
}
```

The value has to be the JSON Boolean `true`, since nothing else takes effect. Setting `false` doesn't force the tools on; it hands the decision back to each person's toggle. The terminal CLI ignores the key either way.